A professor launching a new clinic has an intake form on her laptop and the local rules open in a browser, but no sample client letters yet. What can she do when setup asks for all of them?

The `cold-start-interview` skill in Anthropic's legal-clinic plugin (claude-for-legal repository on GitHub) gives a supervising attorney three options for uploads: paste the contents, share a file path, or say "skip for now." These apply to the handbook, filing guides, local rules, intake forms, example case files, sample motions and sample client letters.

So she can paste the rules, give a path for the form and skip the letters. Skipping has a cost: Claude flags the gap in the practice profile so she can fill it later, and notes that `/ramp`, `/draft` and `/client-letter` will be thinner or fall back to defaults. The skill tells Claude to wait for her reply.